A travel company's agent refreshes descriptions for several hundred hiking trails, and the developer tracks progress by counting files that appear in the container. Claude Managed Agents (beta) reports that progress directly. When the agent starts a dynamic workflow run, a multi-thread job suited to work with many pieces, seven event types describe it:

- `workflow_run.created`
- `workflow_run.status_running`
- `workflow_run.status_idle`
- `workflow_run.status_ended`
- `workflow_run.error`
- `workflow_run.phase_started`
- `workflow_run.phase_ended`

They arrive on the primary thread's event stream, and listing the session's events returns them too. They have no webhooks. Every one carries `workflow_run_id`, so the developer can keep a single progress record per run, keyed on that field. The exception is `workflow_run.error`, where `workflow_run_id` is `null` when no run was created. The workflow itself, and the agent's calls that start and manage runs, are not visible to the client.